A high school chemistry teacher packaged his lab-report grading routine so that Claude could follow it. He gave it a friendly title with capital letters and spaces between the words, and the upload was rejected with "Invalid skill name."

Anthropic's "The Complete Guide to Building Skills for Claude" gives the cause of this error: the name has spaces or capitals. A skill's name is set in the `name` field of the frontmatter, the YAML block in its SKILL.md file. The guide shows a wrong and a correct version side by side:

```yaml
# Wrong
name: My Cool Skill

# Correct
name: my-cool-skill
```

The correct version is all lowercase and has hyphens where the spaces were. The teacher rewrites his own title in the same way, lowering every capital and replacing each space with a hyphen.